To prove that a new Security posture integration really receives events from the Compliance API Activity Feed, give it something to receive. Check first that the organization is one that has Security posture activities. Next, have a person attest to a security control (record a statement about a recommended setting or practice), wait a while, and rerun the request for `org_security_control_attestation_updated`. Until an attestation has been made or changed, the valid response is an empty `data` array.